**Storing the new token after each refresh**

Single use is the rule for refresh tokens in Claude Platform OAuth, a Beta Service: once an app has spent one, the token returned in the response takes its place, so the app saves that new value for next time. The request that does this goes to `https://auth.claude.com/v1/oauth/token` with the `refresh_token`, the client authentication parameters, and `grant_type` equal to `refresh_token`. When the connection was approved with `billing:attribution`, including a `scope` parameter isn't allowed.